**Q: I assumed every slash command typed in Claude Code's agent view gets sent off to a new session. So how would I set the model for the tasks I'm about to dispatch?**

A small set of commands run in agent view itself, and `/model` is one of them. `/model`, `/effort`, and `/fast` set what the sessions you dispatch next start with; `/effort` and `/fast` require Claude Code v2.1.299 or later.

The other commands handled in place are:

- `/exit` and `/quit`, which close agent view
- `/logout`, which signs you out
- `/login`, which opens the sign-in dialog without attaching to a session
- a bare `/resume` (alias `/continue`), which opens the picker of the repository's past sessions

Agent view, opened with `claude agents`, is in research preview.